**Three kinds of ARN accepted by `environment_id`**

`environment_id` determines where a new session's tools run in Claude Managed Agents on Amazon Bedrock (beta). Its value is an Amazon Resource Name (ARN), and three kinds work:

* The ARN of your Amazon Bedrock AgentCore Runtime, which runs the tools in your AWS account.
* The ARN of one of that runtime's endpoints, which also runs them in your AWS account.
* Your Amazon Bedrock project's self-hosted environment ARN, which runs them on your own machine.

You set the field each time you create a session.